Step 6 of the international-expansion skill (employment-legal plugin, Anthropic's claude-for-legal repository) outputs a markdown plan. Below the work-product header, the template begins:

```markdown
## International Expansion: [Country] — [Date]

**First hire target:** [date]
**Headcount (12 months):** [N]
**Roles:** [list]
**Tracker:** ~/.claude/plugins/config/claude-for-legal/employment-legal/expansion-[slug].yaml
```

Three headed parts follow: "EOR vs. Entity" (EOR meaning employer of record), "Who needs to be looped in — and what to ask them", and "Open items ([N] total)", a table with columns for number, item, owner and status.